`jwt_issuer_mismatch` is a failure reason that the Claude Console's Authentication events tab can show when an Idira Secure Workload Access (SWA) workload tries to exchange its JWT-SVID, a short-lived SPIFFE identity token, for Claude API access through Workload Identity Federation. First look at the token's `iss` claim. If `iss` is the issuer URL of your SWA trust domain, set `issuer_url` on the federation issuer to that exact value. Any trailing slash in `iss` has to be included.